`created_at.gte` and `created_at.lt` are the date-range filters of the Compliance API Activity Feed, and they apply to Access Transparency queries just as they do to any other query on that feed. Access Transparency events have the type `anthropic_access` and record human access to covered content by Anthropic personnel. Pagination is also common to the whole feed, as is the response envelope, whose fields are `has_more`, `first_id`, and `last_id`.